Tidying up after a hackathon, the author of a trivia-night question generator assumes that jobs which hit their spending cap have erased themselves. Their conversations are all still there.

Claude Managed Agents sessions (beta) are stateful resources, and a transcript persists until it is deleted. A session budget pauses the session at its cap instead of terminating it, so cleanup means deleting the sessions' transcripts deliberately.

Managed Agents, session budgets included, is not eligible for zero data retention (ZDR). One exception exists: self-hosted Managed Agents under Legacy ZDR. This data-handling status covers three endpoints: `/v1/agents`, `/v1/sessions` and `/v1/environments`.